For an hour, a new hire at a threat-hunting vendor has clicked through account settings looking for a switch that turns on Claude Mythos 5.2. He can see that the model is current, and he guesses that someone simply forgot to enable it.

The status of Claude Mythos 5.2 explains the situation: it reads "Active (verification required)". The model is in service, but only organizations that Anthropic has verified can use it. The route to access is an application. Anthropic runs verification programs, and an organization applies to whichever one covers its use case. The Cyber Verification Program is one such program, and the vendor should check whether it covers threat hunting before applying. Verification belongs to the organization, so this is a step for the company to take. Once verified, the team calls the model on the Claude API as `claude-mythos-5-2`.